**Inspecting Claude's JavaScript with a hook**

You may want a hook to examine the script Claude wrote, and not just the shell commands or other tool calls that the script goes on to make. In Claude Code's experimental Code Mode, the way to do that is to hook the tool that executes the script. Write a `PreToolUse` hook, have it match the tool name `REPL`, and read the JavaScript source from the field `tool_input.code`.